To unmark a customer in Python after you've already stopped sending their Claude API requests with zero data retention (ZDR), write `None` over the eligibility key on their user profile. Stopping those requests has to come beforehand, as this call can't do it. The method is `client.beta.user_profiles.update`, and it takes the beta you used when marking the customer as eligible:

```python
client = anthropic.Anthropic()

client.beta.user_profiles.update(
    "uprof_011CZkZCu8hGbp5mYRQgUmz9",  # replace with the customer's profile ID
    policy_attestations={"efs_edc_20261119": None},
    betas=["platform-efs-attestation-2026-11-05"],
)
```